**Q: How does the privacy plugin in Claude for Legal deal with impact assessments? Does it decide whether one is needed, or only write them?**

It does both, through two commands in the privacy-legal plugin of Anthropic's Claude for Legal repository.

`/privacy-legal:use-case-triage` handles the first question. It determines which of three paths fits a use case: a PIA (Privacy Impact Assessment), a GDPR DPIA (data protection impact assessment), or proceeding.

`/privacy-legal:pia-generation` handles the writing, generating a Privacy Impact Assessment in house format.

The triage result and the generated assessment are drafts for attorney review, not legal conclusions. Anthropic states that the attorney using the plugin is responsible for the legal positions taken in their work product.